**Q: I'm new to Claude Code's sandbox. I gave it write access to a path that is really a symlink to a directory somewhere else, and Bash commands still can't write there. What am I missing?**

Grant the real path, meaning the location the link points to. Claude Code 2.1.323 (November 12, 2026) changed the Bash sandbox on macOS, Linux and WSL to ignore write access granted through a symlink that sits in a writable folder and leads elsewhere or to a missing path. Your grant names the link, so the sandbox disregards it. Replace the link's path with the actual destination in your write grant.